**Getting a head start on tool calls in a streamed browser-and-desktop run**

So that a call can begin while the response is still arriving, a streamed run over Claude's beta browser and computer toolsets sets the tool runner's eager option. In TypeScript, with `browser` and `desktop` as your toolset instances:

```typescript
const runner = client.beta.messages.toolRunner({
  model: "claude-opus-5-6",
  max_tokens: 1024,
  tools: [browser, desktop],
  messages: [
    { role: "user", content: "Copy the heading on example.com into the open text editor." }
  ],
  stream: true,
  runToolsEagerly: true
});
for await (const stream of runner) {
  console.log(await stream.finalMessage());
}
```

The Python SDK's equivalent passes `tools=[browser, desktop]`, `stream=True` and `run_tools_eagerly=True`, collects messages with `stream.get_final_message()`, and is named `client.beta.messages.tool_runner`.